**Q: The Claude Cookbook fraud agent sends "approve", yet my MongoDB transaction shows "approved". Bug?**

That's intentional. After the `record_decision` tool stores a decision, the host-side Python handler in this Claude Managed Agents example sets the transaction's `status` to the past tense:

```python
status = {"approve": "approved", "reject": "rejected"}.get(decision, decision)
db["transactions"].update_one({"transaction_id": transaction_id}, {"$set": {"status": status}})
```

The precedent search, `hybrid_search_similar_frauds`, filters on `DECIDED_STATUSES`, and the seeded data uses the same past-tense vocabulary. Writing `approved` or `rejected` makes the status match, so the newly decided case becomes eligible as precedent in later reviews.